No change goes through until the user approves it: that is the promise the Claude marketplace listing makes for a plugin that works on Facebook and Instagram advertising. Under that approval step, the listing says, the tool can set up campaigns, ad sets and ads, and can look after budgets, bids, audiences and creatives. The tool doing this is Markifact's Facebook Ads MCP, delivered through the Facebook Ads by Markifact plugin.